**Q: I flipped the switches in the Agent SDK workshop's guided demo and the agent got better, which was fun, but it felt like magic. Where do I see what the switches really do?**

Read the `build_options()` function in `agent.py` from top to bottom. It builds the agent's Claude Agent SDK options in Python, and every toggle in `config.py` (`ENABLE_TOOLS`, `ENABLE_SUBAGENTS`, `ENABLE_MEMORY`) maps to one block in it. With all toggles `False`, it returns:

```python
ClaudeAgentOptions(
    model="claude-sonnet-4-6",
    system_prompt=BASE_SYSTEM_PROMPT,
    mcp_servers={},
    allowed_tools=[],
    agents=None,
    hooks=None,
    permission_mode="bypassPermissions",
)
```

Turning toggles on fills the empty options; the sub-agent switch populates `agents`, for example. The workshop presents these options as the whole API surface you need for production agents.